# Code review: a shell script that calls the Claude API's Delete chat compliance endpoint

A teammate submitted this command for deleting a chat through `DELETE /v1/compliance/apps/chats/{claude_chat_id}`, with a note that the script reads `id` from the JSON response to log what was removed and treats every error as final.

```bash
curl https://api.anthropic.com/v1/compliance/apps/chats/$CLAUDE_CHAT_ID \
    -X DELETE \
    -H "Authorization: Bearer $ANTHROPIC_COMPLIANCE_API_KEY"
```

**Comment 1: add the version header.** Of the two headers that this endpoint lists, only `x-api-key` is optional. The other, `anthropic-version`, is a string that is not marked optional, so include it:

```bash
    -H 'anthropic-version: 2026-10-21' \
```

Leaving out `x-api-key` is fine.

**Comment 2: log `claude_chat_id`, not `id`.** The response's `id` field is deprecated. It always carries the same value as `claude_chat_id`, so switching changes nothing in the log output and moves the script onto the recommended field. `claude_chat_id` is a string giving the ID of the Claude chat that was deleted.

**Comment 3: be careful with `type`.** The response may include `type`, a constant string that confirms deletion and defaults to `claude_chat_deleted`. Because the field is optional, the script should not break when it is absent.

**Comment 4: one error can be retried.** A 503 with the error code `chat_delete_remote_sessions_unconfirmed` leaves the chat unchanged, and the request may be sent again. The script should handle that code as retryable.

**Comment 5: guard the input.** Deletion here is permanent and irreversible, so verify `CLAUDE_CHAT_ID` before the call runs.